**Rules for `ids[]` in a file list request**

`ids[]` is a query parameter of the Claude Files API list endpoint, used to check a known set of files in one request instead of paging. It accepts up to 100 file IDs. It can't be combined with `page` or `limit`, the parameters of a paged list. The response is always a single page, so `next_page`, the cursor that normally leads to further results, is `null`. A query string for two files:

```text
ids[]=file_011CNha8iCJcU1wXNR6q4V8w&ids[]=file_011CPMxVD3fHLUhvTqtsQA5w
```